**`Ctrl+G` in Claude Code's plan mode**

`Ctrl+G` opens Claude's proposed plan in your default text editor when you are in Claude Code's plan mode, the permission mode where Claude researches and proposes changes before starting work. In the editor you can change the plan directly, before Claude proceeds with it. This is a different route from the **No, keep planning** option at the approval prompt, where you stay in plan mode and tell Claude what to change.